How much Claude Opus 5.5 saves over Claude Opus 5 depends on the task, and developers should measure it themselves because no one figure applies to every codebase. For well-scoped work, the two models need roughly as many turns, leaving only the lower price as a saving. Open-ended work, where many turns can go to a mistaken idea, should show the widest difference. This view comes from Addy, author of "The cost of a task on Opus 5.5."